A developer on a Claude-based gardening advice chat adds a line limiting how long answers may be. Spending falls, and she is ready to tell the product owner that the change cost nothing.

A limit of this kind is a brevity cap, and it saves money by making replies shorter. Users therefore get less text, which makes it a tradeoff against reply quality and not a free win. Whoever owns the product should see that tradeoff before accepting it.

The way to present it is to report two numbers side by side: the cost saving and the change in median reply length. She can take both from eval runs with and without the cap on the Claude API, changing nothing else between them, and let the owner decide whether the shorter advice is acceptable.